**`tool_use` and `server_tool_use` before the last `fallback` block**

`tool_use` and `server_tool_use` blocks follow different rules when an assistant turn is resent after a mid-stream refusal with server-side fallback (beta) on the Claude API. The dividing point is the last `fallback` block, which marks the final model handover. A `tool_use` block ahead of it is left out, and no `tool_result` is sent for it. A `server_tool_use` block ahead of it stays along with its result, unless it has no result, in which case it is dropped.